**Claude Code crashes silently at launch**

When Claude Code exits on startup without printing anything, the Node version is worth checking, since Node 18 is the minimum that Claude Code requires. Running `node -v` prints the version in use. For anything below 18, `nvm install --lts` installs a current release. The same outdated Node can instead produce an explicit error that reads "Node version not supported".